`sub` names your app's back end inside a Claude Platform OAuth (beta) client assertion, the JWT that your identity provider signs. An example value is `workload:prod:claude-integration-backend`. When the app's client authentication settings include a subject pattern, `sub` must match it. Any JWT from the provider that fits the pattern and the app's claim conditions is accepted by `auth.claude.com`, so tighter settings leave fewer JWTs able to authenticate as the app.